`{"type": "adaptive"}` is not an accepted value for the `thinking` field in the Claude API's OpenAI SDK compatibility layer, and sending it returns a 400 error. Adaptive thinking can still occur through the layer. Some models reject the `enabled` thinking type in the native Claude API, and for those models the layer converts `enabled` to adaptive thinking. In that case `budget_tokens` is required in the request but has no effect.